Reading about a new feature has never been enough for the training lead at a publishing house. Before he writes instructions for editors, he wants to watch something work from start to finish and ask about whatever confuses him. The format Anthropic announced for its webinar "Claude Rearview Roadmap Review: December 2026," set for December 17, 2026, from 1:00 to 2:00 PM PT, offered both. One launch was to get a full demo, shown live, covering how it works end to end. The session was also to include 15 minutes of open Q&A. Only one launch was promised the full demo, so he could not expect every recent change to be shown that way.